An online bookstore's team is improving three Claude features at once: search, review summaries and gift suggestions. Each has its own eval loop and its own results page, and someone has been hand-editing a list of links so colleagues can find them all.

In the claude-api skill's eval hill-climbing workflow (`/claude-api hillclimb`), each of these loops is a flow with a directory under `.claude/hillclimb/`. When several flows run in parallel, the full report viewer can generate the link page with `--index`:

```
node shared/evals/report/build-report.mjs --index .claude/hillclimb/
```

This writes an `index.html` that links every child flow's report. The script path is relative to the skill's base directory, and `bun` can run it too. The option belongs to the full viewer, so `build-report.mjs` must be on disk; the lite builder, `build-report-lite.mjs`, does not provide it.